Onboarding a project, adding OpenTelemetry instrumentation, creating monitoring agents, tracking deployments, querying telemetry and diagnosing incidents each have a dedicated slash command in one Claude Code plugin. In that order, the commands are `/firetiger:setup`, `/firetiger:instrument`, `/firetiger:create-agent`, `/firetiger:monitor-deploy`, `/firetiger:query` and `/firetiger:investigate`. These six make up the command set of the Firetiger plugin, whose marketplace listing says they cover the full observability lifecycle from setup through incident investigation.